Judging a new security event against the full context of the user, system and organization requires a picture of the customer's environment. Claude-powered agents supply that picture as a living model of every entity, asset, behavioral baseline and cross-source relationship, used in place of generic rules. Anthropic's case study says this context is what makes detections effective on the platform built by the cybersecurity startup Artemis.